# One extraction task, three request skeletons

Structured outputs let the Claude API turn prose into typed fields by holding the response to a JSON schema. Take an email saying that John Smith (john@example.com) is interested in the Enterprise plan and wants a demo next Tuesday at 2pm. The schema requires three strings, `name`, `email` and `plan_interest`, plus the boolean `demo_requested`. `claude-opus-5-6` returns "John Smith", "john@example.com", "Enterprise" and `true`; the final value decodes to a true boolean, which PHP's `var_dump` reports as `bool(true)`. The task is the same in every SDK, but the scaffolding around it follows each language.

**PHP uses named arguments in camelCase.** Messages are arrays keyed by `'role'` and `'content'`, and `outputConfig:` is the addition that requests structured output.

```php
$client = new Client();
$message = $client->messages->create(
    maxTokens: 1024,
    messages: [['role' => 'user', 'content' => $prompt]],
    model: 'claude-opus-5-6',
    outputConfig: OutputConfig::with(format: JSONOutputFormat::with(schema: $schema)),
);
```

**Ruby uses keyword arguments and bare hashes.** No helper class surrounds the schema.

```ruby
client = Anthropic::Client.new
response = client.messages.create(
  model: Anthropic::Model::CLAUDE_OPUS_5_6,
  max_tokens: 1024,
  messages: [{ role: "user", content: prompt }],
  output_config: { format: { type: "json_schema", schema: schema } }
)
```

In these two snippets, the prompt variable holds the instruction and email, and the schema variable holds the schema as an array or hash.

**Rust uses an async entry point and a builder.** The program begins as follows, then fills in `MessageCreateParams::builder()` and awaits `client.messages().create(params)`.

```rust
use anthropic::{
    Client,
    types::messages::{JsonOutputFormat, MessageCreateParams, MessageParam, Model, OutputConfig},
};
use serde_json::{Value, json};

#[tokio::main]
async fn main() -> anthropic::Result<()> {
    let client = Client::from_env()?;
    let prompt = "Extract the key information from this email: ...";
    let question = MessageParam::user(prompt);
    // build the format and params, then send the request
    Ok(())
}
```

`Client::from_env()?` supplies the client, `MessageParam::user` makes the user turn, and `serde_json` provides `json` for the schema and `Value` for the result.